The counts vs MT% scatter plot sets each cell's total counts against its mitochondrial percentage (MT%). The scverse guidelines in the single-cell-rna-qc skill of Anthropic's bio-research plugin expect a negative correlation here, because dying cells have fewer counts. Vertical stratification may indicate batch effects, and cells combining high counts with high MT% are suspicious. The related genes vs MT% plot looks similar but often shows a weaker correlation, and it is useful for identifying cells with gene detection issues.